"I added the key yesterday, so are we done?" writes a developer on a community theater's ticketing bot, which runs on Claude Platform on AWS. The team's AWS KMS key is added in Claude, but no workspace uses it yet.

With customer-managed encryption keys (CMEK), attaching is a separate step from adding. It happens on the Data retention page of the Claude Console:

1. Pick the workspace in the dropdown menu at the top of the page.
2. Choose the key under **Encryption key** and click **Save**.
3. Select the checkbox confirming that you have read the CMEK documentation, and click **Confirm**.

Success shows as **Workspace settings updated.** The developer should double-check both selections first, since the attachment is irreversible and also turns on Access Transparency, which can't be turned off. The workspace must have no key attached and can't be the Default Workspace.